# How to get a claude.ai chat moving again after a blocked-by-policy message

In a Claude Enterprise organization with Inference hooks, Anthropic sends each governed prompt to the organization's AI security server and waits for an allow or deny verdict before inference runs. These steps cover claude.ai on the web, in Claude Desktop and in the mobile apps.

**Why the cleanup falls to you.** The server can only allow or deny. It has no way to rewrite a prompt or redact the part that broke a rule, so a data loss prevention (DLP) match rejects the request as a whole. The rejected message also remains in the chat. Every request includes the entire conversation, which means that anything you send next carries the rejected message along, and a server that evaluates the whole transcript denies that request too.

**Steps**

1. Read the reason shown in the blocked-by-policy message and find where the content entered the chat.
2. Edit the denied message, or an earlier one. Don't type a cleaned-up copy as a new message, because the original would still be sent above it.
3. Check the attachments while you edit. On the web and in Claude Desktop, the edit resends them unless you remove them.
4. Confirm that nothing left in the request points Claude to a file with the same content that it would read again.
5. Send the edit.

**If you don't need the history.** Open a new chat. Other Claude apps have their own fresh start, since recovery differs by app: `/clear` in Claude Code and **New task** in Cowork. In Cowork, **New task** is the right choice when the denied content is in a file or an earlier message.